**Q: HubSpot campaign creation in canva-creator: which endpoint, which fields?**

The HubSpot staging reference in the canva-creator skill (Anthropic's small-business plugin) uses `POST /marketing/v3/campaigns`. The body carries `name`, `startDate`, `endDate`, `currencyCode` and a `utm` object with `source`, `medium` and `campaign`. The currency is taken from the Business context block. Its example request:

```
POST /marketing/v3/campaigns
{
  "name": "Summer Sale 2026 — Social",
  "startDate": "2026-06-01",
  "endDate":   "2026-06-30",
  "currencyCode": "<Currency from the Business context block, e.g. AUD>",
  "utm": {
    "source": "social",
    "medium": "owned",
    "campaign": "summer-sale-2026"
  }
}
```

HubSpot responds with `{ "id": "<campaign_id>", ... }`. That `id` is the campaign ID, a UUID, and Claude saves it so that each social post can be associated with the campaign.